An online shop's support bot can issue refunds, and the owner wants a staff member to click yes or no first. In Claude Managed Agents, a tool call can pause for approval, and the client settles it with a `user.tool_confirmation` event. The Python reference loop (`anthropic` 2.19.0 or later, the first version with permission policies on custom tools) does it this way, where `call` is the tool-use event and `approved_by_user` is the developer's own async prompt:

```python
approved = await approved_by_user(call.name, call.input)
await sessions.events.send(session.id, events=[{
    "type": "user.tool_confirmation",
    "tool_use_id": call.id,
    "result": "allow" if approved else "deny",
}])
```

Here `sessions` is `AsyncAnthropic(max_retries=10).beta.sessions`. The `tool_use_id` field holds the ID of the tool-use event itself, and `result` is `"allow"` or `"deny"`. Showing `call.name` and `call.input` lets staff see which refund they are approving.